Environment variable credentials, stored in Claude Managed Agents vaults, gained a setting named `injection_location` on June 30, 2026. The credential's value is substituted at egress, meaning as the agent's request goes out. The setting controlled where that substitution happened, with three possibilities: the outbound request's headers, the request body, or both.